The Official Rules of Anthropic's 2025 Claude 4 Invite Sweepstakes are governed by, and interpreted under, the laws of the State of California, without giving effect to conflict of law principles. Any dispute arising out of or relating to those rules is resolved exclusively in the state or federal courts located in San Francisco, California.